**Too many specialist subagents in Claude Code**

Custom subagents in Claude Code are reusable specialists that Claude delegates to automatically when a task matches their description. Anthropic's subagents guide warns against defining one for everything: flooding Claude with options makes automatic delegation less reliable. According to the guide, most teams settle on a handful of well-scoped agents rather than a sprawling roster.